**Q: Our pipeline can tell when a Claude task failed. Is there a way to exploit that instead of paying for top effort everywhere?**

There is: run tasks at a lower effort level first, then send only the failures back through at higher effort. Anthropic's tests put this at about 40% less than running the whole set at `high`. Quality did not suffer, since the pass rate was the same or slightly better. You pay in time rather than money, and only on part of the workload: each task that fails needs a second attempt before it finishes. Tasks that pass on the first try involve no extra step.